`ant profile set base_url https://api.anthropic.com --profile admin` points the `admin` profile of the `ant` CLI directly at the Claude API host. Run it after a privileged login, because an existing profile retains the base URL from its first login. It is one of two steps for keeping a privileged token away from a proxy or gateway named in `ANTHROPIC_BASE_URL`. The other is to begin every command on that profile with `env -u ANTHROPIC_BASE_URL`:

```sh
env -u ANTHROPIC_BASE_URL ant --profile admin models list
```